**Hooking outgoing requests in Python to restore `X-Api-Key`**

*Beginner question. Since upgrading, our proxy can't find the key, because it only looks at `X-Api-Key`. Is there a hook where I can rewrite headers before each call?*

Yes: give the HTTP client an `auth` function. The Anthropic Python SDK on Claude API version `2026-10-21` puts the key in `Authorization: Bearer <key>`, and this function moves it back. It receives an `httpx2.Request`, swaps the header when `Authorization` equals `Bearer {api_key}`, and returns the request:

```python
import httpx2
from anthropic import Anthropic, DefaultHttpxClient


def send_x_api_key(request: httpx2.Request) -> httpx2.Request:
    if request.headers.get("Authorization") == f"Bearer {api_key}":
        del request.headers["Authorization"]
        request.headers["X-Api-Key"] = api_key
    return request


client = Anthropic(api_key=api_key, http_client=DefaultHttpxClient(auth=send_x_api_key))
```

The function runs on every request the client sends, retries included. With `AsyncAnthropic`, reuse it as `http_client=DefaultAsyncHttpxClient(auth=send_x_api_key)`.